An apartment-search assistant asks its user for permission constantly: before scrolling results, before every click, before every page load. The developer had added an approval prompt only because he wanted a person to check scripts before they ran.

He assumed the hook fired only for the risky actions. In the beta browser toolset of Anthropic's Python and TypeScript SDKs, which links Claude to a browser driver you supply, the SDK calls the `confirm` callable before every call that is about to run, not just `javascript_exec` and `file_upload`. With no `confirm` callable at all, nothing is asked.

So the callable must do its own filtering by member name, where a member is one browser action:

```python
from anthropic.tools.browser import BetaConfirmContext

GATED = {"javascript_exec", "file_upload"}

def confirm(context: BetaConfirmContext) -> bool:
    if context.member not in GATED:
        return True
    return ask_user(f"Allow {context.member} on {shown(context.tab_url)}?\n{shown(context.input.to_dict())}")
```

`ask_user` is his own prompt function, and `shown` wraps `json.dumps(value, ensure_ascii=True, indent=2)`.